**How an app identifies itself when starting an approval**

Your app proves its identity to `auth.claude.com` with a JWT from your identity provider. Since that JWT rotates, Python code for Linked billing, part of the Claude Platform OAuth beta, loads it fresh for every pushed authorization request, the call that passes approval details from your back end:

```python
import os
from pathlib import Path

jwt = Path(os.environ["CLIENT_ASSERTION_FILE"]).read_text().strip()
```

Set `client_assertion_type` to `urn:ietf:params:oauth:client-assertion-type:jwt-bearer` in the request body, and place the token itself in `client_assertion`.